An attorney juggling handbook revisions across several matters cannot find where yesterday's write-up was saved, and wants to know which files the assistant draws on. When matter workspaces are enabled under `## Matter workspaces` in the practice-level CLAUDE.md, the handbook-updates skill in Anthropic's employment-legal plugin gives Claude three instructions. It is to load the active matter's `matter.md` for matter-specific context and overrides. It is to write outputs to the matter folder:

```
~/.claude/plugins/config/claude-for-legal/employment-legal/matters/<matter-slug>/
```

And it is never to read another matter's files unless `Cross-matter context` is `on`. The attorney should look in the folder named with the slug of the matter that was active yesterday. None of this applies when workspaces are disabled, which is the default for in-house users.